A bakery-franchise developer is drafting the opening message for an agent that will tidy delivery schedules at 2 a.m. He is also picking its tools, and one of them asks for a person's approval before acting.

At that hour nobody is awake to approve. The job is a scheduled deployment on a self-hosted Claude Managed Agents server, which starts a session at each set time, and such a run can stop to wait for a person. A wait for approval can hold a worker for an hour. Two choices address this. Give the agent tools that need no approval, and say in the run's first message that no one can reply, for example:

```
Tidy tomorrow's delivery schedule. This run is unattended:
nobody is there to answer questions.
```

Afterward, the session history shows whether the agent finished the work.